An Android developer at a bike-sharing company has Zoom Virtual Agent showing inside the app, and now needs the app's own code to be connected to it. The Zoom plugin, a partner-built Claude plugin in Anthropic's GitHub repository anthropics/knowledge-work-plugins, addresses this in step four of its Virtual Agent 5-Minute Runbook, "Native Bridge (Android/iOS)". The native bridge is the link between the Virtual Agent SDK and the Android or iOS app around it.

The runbook says to inject this object on readiness:

```
window.zoomCampaignSdk.native
```

Readiness refers to the runbook's lifecycle step, which waits for `zoomCampaignSdk:ready` or `waitForReady()`. He then wires three callbacks: `exitHandler`, `commonHandler` and `support_handoff`. The same checklist applies to his colleague building the iOS version, since the step covers both platforms.